# Worked example: attaching a CMEK key to a busy workspace and a new one

A team on Claude Platform creates one customer-managed encryption key (CMEK), a key in its own cloud that protects data Anthropic stores. Since one key can serve several workspaces on Claude Platform, the team attaches it to two workspaces on Monday at 09:00.

**Workspace A has handled requests for months.** In a workspace that is already in use, the key can need up to a day to take effect. Three files show the result:

| File | Written | Protected by |
|---|---|---|
| 1 | Last month | Anthropic's key |
| 2 | Monday, after attachment but before the key takes effect | Anthropic's key |
| 3 | After the key takes effect | The team's key |

Files 1 and 2 do not move over later. CMEK covers only what is written once the key is in effect, and earlier chats, files, and sessions are not re-encrypted.

**Workspace B is new and has never received a request.** A key attached ahead of the first request takes effect with that request, so there is no waiting period during which data lands under Anthropic's key.

This difference is the reason Anthropic recommends a new workspace for CMEK. The same timing rules hold on Claude Platform on AWS.

To review the setup afterward, the team can read the Compliance API Activity Feed for changes to its CMEK configuration. The feed omits key operations, so the wrapping and unwrapping of data keys will not be listed there.